"My personal Drive is already hooked up to Claude. How do I get the choir's Drive in there too?" The question comes from a volunteer choir secretary whose sheet music lists and rehearsal schedules sit under a separate Google login.

The starting point is Customize. He opens Google Drive in Customize and chooses Add another account. The same two steps apply to the other Google services: to add a second inbox he opens Gmail in Customize, to add a second calendar he opens Google Calendar there, and in each case he chooses Add another account. This works because Claude supports connecting more than one Gmail, Google Calendar, or Google Drive account. Multiple accounts are in beta on the Free, Pro, and Max plans.